Claude Platform on AWS is a way to reach the full Anthropic platform through an AWS account. It includes the Messages API, Agent Skills, code execution and beta features. Anthropic operates the service. AWS contributes three things: the authentication layer (SigV4 request signing or an API key), access control based on AWS IAM, and billing integration through AWS Marketplace.